**Q: I counted six skills in Anthropic's Finance & Accounting plugin, separate from the slash commands. Did I get that right?**

Yes, six is correct. The Finance & Accounting plugin in Anthropic's anthropics/knowledge-work-plugins repository bundles these skills, each covering the practices or methodology for one area of accounting work:

1. `journal-entry-prep`
2. `reconciliation`
3. `financial-statements`
4. `variance-analysis`
5. `close-management`
6. `audit-support`

They are listed separately from the plugin's five slash commands, which are `/journal-entry`, `/reconciliation`, `/income-statement`, `/variance-analysis` and `/sox-testing`. Two names appear in both lists: `reconciliation` and `variance-analysis` each exist as a skill and, with a leading slash, as a command.